Before spending an afternoon rewording how his team's Agent Skills are described, an IT administrator asks whether the approach has produced any reported result. Anthropic published one in March 2026. Skill-creator has a description tuning feature that analyzes a skill's current description against sample prompts and suggests edits to cut both false positives and false negatives, so the skill triggers when it should. Anthropic ran it across its own document-creation skills and reported improved triggering on 5 out of 6 public skills. The figure is Anthropic's own, it concerns triggering and not output quality, and it covers that set of document-creation skills. To try the feature in Claude.ai or Cowork, the administrator asks Claude to use the skill-creator.